Up to 4 hours, rather than one, is how long finished agents usually remain ready after Claude Code 2.1.341, provided the agents view is open. Compaction speed was another improvement in that version. The gain came from dropping the draft step, so the summary is written straight away, and it applies to three features: `/compact`, auto-compact and `/rewind`.